For a home-renovation estimator, a generic summary of a long tool conversation isn't enough: the developer wants a say in how the summary is written, and had planned to build a summarizing step of their own.

Server-side compaction, which summarizes the conversation inside the Claude API, has settings beyond its trigger. The `compact_20260112` edit also offers custom `instructions` and `pause_after_compaction`, and `instructions` is the one to look at for this estimator. The basic setup in the TypeScript SDK's tool runner for API version `2026-10-21` uses the `compact-2026-01-12` beta:

```typescript
const runner = client.beta.messages.toolRunner({
  // ...
  betas: ["compact-2026-01-12"],
  context_management: {
    edits: [{ type: "compact_20260112", trigger: { type: "input_tokens", value: 100_000 } }]
  }
});
```

The Ruby SDK's `tool_runner` takes the same beta and edit. In both languages the trigger threshold has a minimum of 50,000 tokens.